So that a user can approve each kind of operation on its own, reading, writing, and deleting Customer.io data are not bundled into one tool when Claude works in a workspace. A delete uses `cio_delete_api`, a write uses `cio_write_api`, and a read uses `cio_read_api`. This three-way separation is how the Customer.io connector in the Claude marketplace is designed.